A consultancy is scoping a Slack automation project for two clients, a furniture retailer and a small design studio. The plan is a script that hands Claude the right tools in each team's channel, and the lead developer has to confirm which client can use it.

The script would call the Claude Tag API to manage Bundles, which are named sets of access such as repositories, plugins, and credentials that get attached to Slack channels or workspaces. Eligibility comes first: the Claude Tag API is available to Claude Enterprise organizations only. If the retailer is a Claude Enterprise organization and the studio is not, only the retailer can run the script.

The API, Bundles endpoints included, is in beta. Its beta header is `experimental-claude-tag-2026-10-21`, and in the Python SDK the Bundle calls sit under `client.beta.organization.claude_tag.bundles`.